**What the event stream shows, and what it hides, when a workflow run finishes**

Claude Managed Agents (beta) lets an agent start a *dynamic workflow run*, a job suited to work with many pieces, such as hundreds of documents. A client learns about a run only through session events, and one step at the end of a run has no event at all.

When a run finishes, the stream carries `workflow_run.status_ended`. The server then hands the agent an *ending notice*, and the agent takes a turn in response. The notice itself never appears on any stream. The client sees only its consequences, namely the events the agent produces during that turn. Because the agent is free to start a new run in this turn, the end of one run is a reason to look again at which runs are open, not a sign that the session has finished. One case differs: a run cut off by archiving or terminating the session brings neither notice nor turn, and `session.status_terminated` comes next.

An invisible step still has to be accounted for, and the platform supplies a guarantee for it. No `session.status_idle` with `stop_reason` `end_turn` is emitted until the agent has read the notice. An `end_turn` idle therefore proves indirectly that the hidden step took place. The other stop reasons, `requires_action`, `budget_reached` and `retries_exhausted`, give no such proof.

The completion rule follows from this. The work is done at the first `end_turn` idle that arrives while zero runs are open. Both parts are required. A run paused by an interrupt remains open, and an idle triggered by the client's own request, an interrupt for example, is not accepted as that first idle.